Lena, a backend developer, draws a timeline of which release of each Claude plugin was live. Her script crashes on one record with an empty "before" value and draws a pointless arrow on another where before and after match.

Both records are valid. In the Compliance API feed (`GET /v1/compliance/activities`), a `claude_plugin_served_version_updated` activity reports an update to a plugin's served version with two fields. `to_plugin_version_id` is the served version after the update and is always present. `from_plugin_version_id` is the served version before the update, and it is optional.

Three cases follow. Different IDs mean the served version changed. Equal IDs mean the update kept the served version. An unset `from_plugin_version_id` means the plugin had no served version until then. Lena now skips the arrow when the IDs match and starts a new line on the chart when the earlier ID is missing.